**Which status line a Claude Code developer sees**

Three places can define a Claude Code status line: the developer's own settings, the computer's managed settings, and the organization's JSON in the Enterprise Admin Console. The console's `statusLine` value wins over the other two on Claude Code 2.1.336 or later. With no value in the console, Claude Code displays the one from the computer's managed settings, but only from version 2.1.337 onward, since earlier versions don't display it even then. Developers working in the VS Code panel see no status line, because that panel doesn't have one.